A translation service runs on Claude Models on Google Cloud (Google managed). A publisher wants its own staff to review what safety monitoring finds. A colleague recalls that Google Cloud supports Claude Opus 5 for this, yet the developer sees only Fable models named for their platform.

Both are right, about different variants. Enterprise Frontier Safeguards (EFS) for customer traffic lets eligible customers use supported models with safety data in a bucket the vendor or customer holds. On the Google managed variant, it is in beta on the Messages API for only Claude Fable 5.2, Claude Fable 5.1 and Claude Fable 5. Claude Models on Google Cloud (Anthropic managed), also in beta, adds Opus, Sonnet and Haiku models, Claude Opus 5 among them.

The developer can pick a Fable model and follow the Google Cloud setup steps for platforms, or use the Anthropic managed variant for Opus.